To steer practice toward subtopics where a student has been weak, the law-student plugin in Anthropic's claude-for-legal repository draws on past results for the same subject. Those results sit under `session_history` in `~/.claude/plugins/config/claude-for-legal/law-student/study-plan.yaml`, and the file is loaded only if it exists. The weighting is carried out by `session`, the plugin's skill for running a set number of questions on one subject.